An evaluation suite made up only of routine tasks gives a misleadingly modest picture of some models. Reliable results on straightforward work are expected here, but they tend not to reveal the upper end of the capability range. To judge Claude Fable 5 fairly, follow the practice of the teams with the best outcomes and hand it your toughest unsolved problems rather than only simple ones.